# Worked Example: A Browser Upload to Zoom Scribe Shows `504`

Suppose a developer hosts a web page where users upload recordings for Zoom Scribe fast mode, the mode that transcribes one short file and returns JSON immediately. A user uploads an MP4 of about 59.2 MB, and the page shows `504`. The preflight runbook in the partner-built Zoom plugin for Claude gives a way to work through it.

**Read the backend logs.** If they later show `200`, the transcription succeeded and the browser or edge timed out first. The runbook reports the same pattern from its deployed sample: a ~59.2 MB MP4 finished in ~32-34s on the backend, yet some requests of that size still surfaced as a frontend `504`. In that sample, a ~17.2 MB MP4 took ~26s and a ~38.6 MB MP4 took ~26-37s. The runbook labels these figures deployment observations, not hard API guarantees.

**Change the request flow.** The recommended design is an async wrapper:

1. The browser uploads the file once.
2. The backend returns `202` with a request ID.
3. The frontend polls by that ID for completion.

With this flow, a successful transcription is not lost to a timeout race. The backend forwards the uploaded file to Zoom with `multipart/form-data` and does not wrap it as a `data:` URI in JSON.

**Recognize the neighboring failures.** Had the upload returned `413 Request Entity Too Large` before the app logged anything, the cause would be a reverse proxy limit and not Scribe. A schema error from fast mode would mean a wrong request body or wrong config fields. In a batch job where some files lack transcripts, the step is to inspect `/jobs/{jobId}/files` before re-submitting the whole batch.